An IT automation agent on Claude Opus 5.6 was partway through a turn with two tool calls when a safety classifier stopped it with `stop_reason: "refusal"`. Neither call ran. The developer wants to continue the conversation and send a note telling the model that a classifier stopped it, but isn't sure where that note belongs.

Placement depends on what the application kept.

* **The stopped response stays in the history, in whole or in part.** Send a `user` message after it. Begin that message with one error `tool_result` block for every tool call that didn't run, then include the note. Here that means two error blocks first.
* **None of the stopped response was kept.** Append the note as a `text` block at the end of the last `user` message.

The note asks Claude Opus 5.6 to assume the stop was right and not reproduce the content.